**Field guide: four ways a Claude API agent reaches outside the conversation**

Each Anthropic-provided tool below opens a different surface to Claude. One task touches all four: updating a small website after a library it depends on has shipped a new version.

**The web.** The release came out after Claude's training cutoff, so the agent needs *web search / fetch*. Claude issues a query for the release, or a URL if the changelog's address is known. Anthropic executes the request on its servers and returns results with citations. The same tool covers news and current events.

**The files.** The site's source lives in the developer's own environment. With the *text editor* tool Claude views the configuration file, edits the version line and creates a new notes file. This tool is client-side, so all three operations pass through the developer's implementation.

**The shell.** Installing the package and running the build calls for *bash*, also client-side. Claude only emits the commands. The harness, which is the developer's code that handles tool calls, executes them. Developers need not start from nothing for either tool: a reference implementation from Anthropic exists for bash and another for text editor.

**The screen.** A passing build does not show whether the menu still opens. *Computer use* is meant for GUIs, web apps and visual interfaces. Claude captures a screenshot of the page, sends a mouse command to click the menu, types into the search box with keyboard commands, and takes another screenshot to see the outcome.